**One-off classification needs only one prompt**

A single classification prompt is enough when content has to be classified as a one-off and a changing policy isn't part of the picture. Building a compiler that turns policy prose into rules, an extractor that reads submissions into typed fields, and a rule engine that issues verdicts would be more than such a task needs. This judgment belongs to the README of "Content policy enforcement with Claude" in Anthropic's claude-cookbooks repository, which calls its own three-part pattern overkill in that case.